**I build Claude Tag Bundle repo entries by stripping `https://` off clone URLs, so I get `github.com/acme/api`. Fine?**

That string isn't a valid form. In a Claude Tag Bundle repository entry, a leading `host/` segment names a GitHub Enterprise host, and `host` is never `github.com`. For repositories on github.com, drop the host as well and write `acme/api` for one repository or `acme/*` for every repository that the GitHub App reaches in that organization.

Keep the three-part forms, `host/owner/repo` and `host/owner/*`, for GitHub Enterprise hosts; only the write access list takes them. In every form, `owner` is a GitHub organization. Your conversion code therefore needs a branch: remove the host for github.com URLs and keep it for Enterprise ones. The Claude Tag API is in beta and limited to Claude Enterprise organizations.